**Three kinds of user in the corporate-legal plugin, compared**

Part 0 is the first stage of the cold-start interview that sets up Anthropic's corporate-legal plugin (repository anthropics/claude-for-legal). It asks who will be using the plugin day to day and offers three answers. The choice feeds the work-product header, the label placed on every memo, consent, minutes draft and diligence memo.

| Option | Who it covers | Header on outputs |
|---|---|---|
| 1. Lawyer or legal professional | Attorney, paralegal, legal ops working under attorney oversight | Privilege header |
| 2. Non-lawyer with attorney access | Founder, business lead, contracts manager, HR, procurement, with an in-house or outside attorney to consult | "research notes, review with counsel" |
| 3. Non-lawyer without regular attorney access | Someone handling the work alone | "research notes, review with counsel" |

Options 2 and 3 keep every feature: research, review, drafting and tracking. The skill instructs Claude to explain once, and not on each output, that results will be framed as research for attorney review. In place of "GREEN — sign it," the user gets what was found and the questions to ask before signing.

Option 3 adds guidance on finding a lawyer. The skill points first to the professional regulator: the state bar in the US, the SRA or Bar Standards Board in England & Wales, the Law Society in Scotland, Northern Ireland, Ireland, Canada or Australia, or the local equivalent. According to the skill, most of these offer a lawyer referral service, which it calls the fastest starting point. Small businesses are also directed to local law school clinics and equivalents such as SCORE mentors in the US, and individuals to legal aid organizations.